**Q: If all I have is a rough idea typed out in plain English, can Claude turn it into a whole PowerPoint deck? And what about when a client insists on their own template?**

Claude for PowerPoint, the add-in for Pro, Max, Team, and Enterprise plans, handles both cases. Starting from nothing, you describe the presentation in natural language and it generates the full deck structure, for example from a request like "Create a 10-slide deck walking through our market entry hypotheses." When a client or corporate template already exists, load it first and Claude for PowerPoint builds the new slides with that template, taking layouts, fonts, and colors from the slide master.